Hundreds of interview transcripts sit in a folder on Marisol's laptop. She is an oral historian, and she wants a model to read a large batch at once and write a long thematic summary. Her question is how much text can go in and how much can come back.

For Claude Fable 5.1, Anthropic's changelog gives two numbers. The context window, which is the amount of text the model can work with at one time, is 1M tokens by default. The max output, which caps the length of a response, is 128K tokens. Tokens are the units in which text is counted. Claude Mythos 5.1, which is for Project Glasswing participants, has the same two figures.

Marisol can plan her batches against the 1M token window and keep each requested summary within 128K tokens.